The Google GenAI SDK is the library that the Claude Academy course on Claude with Google Cloud's Vertex AI uses to work with embeddings on Vertex AI. Embeddings are lists of numbers that represent a text's meaning. The SDK is installed with pip under the package name `google-genai`:

```bash
pip install google-genai
```

In Python, it is then imported as follows:

```python
from google import genai
```